**What goes in a macOS profile to allow two organizations in Claude Desktop?**

*First time building a configuration profile. I need Macs to accept logins from two of our Claude organizations. What do I type, and under which domain?*

Claude Desktop on macOS reads its preferences from the `com.anthropic.claudefordesktop` domain, so Team and Enterprise administrators build the configuration profile for that domain and deploy it with their MDM tool. Add the `forceLoginOrgUUID` key, which requires a login to belong to a listed organization. Its value must be a string that contains the JSON array as text:

```xml
<key>forceLoginOrgUUID</key>
<string>["<uuid-1>","<uuid-2>"]</string>
```

Replace the placeholders with your organization UUIDs. Quit and reopen Claude Desktop once the profile lands, because the setting is read at launch.